**Q: I assumed the model making the final call in a multi-agent setup has to see everything: the whole manual and all the tools. Is that how the Claude Cookbook's claims example works?**

No. In "Cost Optimization on the Claude API" (August 9, 2026), the Sonnet orchestrator, the call that decides each claim, keeps a short context. It never sees the underwriting manual. Its system prompt is a rule card, a condensed list of the manual's decision rules, and its user message holds the claim summary plus the findings from five Haiku subagents.

Its tools are only the terminal actions that close out a decision, such as `approve_claim` and `route_to_supervisor`. The card ends with "Take exactly one action via the tools provided." This brevity cost accuracy: the card omitted an exception, and one claim was wrongly denied in both trials.